When a task is complex and Claude's responses to it need to be more consistent, split the work into smaller pieces that are each consistent in themselves. Give Claude one prompt per piece, with each prompt limited to exactly one subtask. On Claude Platform, this way of dividing a complex job across several focused prompts is called chaining prompts, or prompt chaining.